Some flaws stop a pitch deck from being delivered to a client: mismatched numbers, factual errors and data that contradicts the narrative are rated Critical. One tier down, Important marks things that should be fixed, namely language, missing sources and terminology drift. Font sizes, spacing and date formats fall under Minor, as polish. This three-level scale, reported in the structure of `references/report-format.md`, is how ib-check-deck, the deck checker in Anthropic's anthropics/financial-services repository, sorts its findings.